**I'm new to putting Zoom meetings inside an Unreal project. What are the moving parts supposed to be?**

The partner-built Zoom plugin for Claude, in the anthropics/knowledge-work-plugins GitHub repository, has an Unreal architecture page in its Meeting SDK skill that breaks a Zoom Meeting SDK integration into four layers. First is the Unreal game/app layer, made of your C++ code and Blueprint graphs. Second is the Unreal wrapper layer, which adapts SDK methods for use from Blueprint and C++. Third is the core Meeting SDK layer, which the page calls the native behavior baseline. The fourth is a backend signature/token service.